**New here. What's the underlying idea that separates the two types of Claude offering?**

*I keep seeing "promptable" and "non-promptable" and would like the principle instead of a list of examples.*

Ask who decides what Claude gets used for. In a promptable offering, your own customers, called end customers, make that decision. They give open-ended instructions and get open-ended output, which amounts to something close to general API access to Claude.

In a non-promptable offering, your product makes the decision. It does so by reliably limiting the instructions, the output, or both. On Claude Platform, the difference matters when you offer end customers Enterprise Frontier Safeguards (EFS) or, on certain models, zero data retention (ZDR).